Tomás writes the script that fetches credentials for his hospital supply company's desktops. Sometimes it should ask the person to sign in again, and sometimes it should stay quiet, so he had been planning to guess from the time of day or a marker file he writes himself.

Claude Desktop on 3P, the third-party mode of Claude Desktop, gives him a signal instead. When the organization sets `inferenceCredentialHelper` to the absolute path of an executable that prints the credential, the app sets `CLAUDE_HELPER_CONTEXT` so that the script can decide whether to prompt the user. Tomás reads `CLAUDE_HELPER_CONTEXT` at the top of his script and branches on it; the guide "Write a credential helper" lists its values. Whichever branch runs, standard output must still contain only the token or the token-and-headers JSON, with no prompts in it, and the script must exit with code `0`.